# Anatomy of a customer-paid Claude API request

Three things travel with a request that charges a customer under Linked billing, the beta Claude API feature that lets a product's customers pay for their Claude usage from their own Claude organization. Each one answers a different question.

**Who is sending?** The sender is the app's operator service account. This non-human account belongs to the developer's Claude organization, and the back end uses it for customers' traffic. No other account is able to bill a linked customer. A customer's own OAuth access token counts as that account, though it can charge that one customer only.

**Whom is the request for?** The `anthropic-user-profile-id` header names the customer's user profile, which is the record in the developer's organization that stands for that customer.

**Who pays?** The body settles this. The fragment below charges the customer named in the header:

```json
{
  "billing_policy": {
    "bill_to": "user_profile"
  }
}
```

| Body sent by the operator service account | Payer | Beta header `user-profiles-billing-2026-10-01` |
| --- | --- | --- |
| `bill_to` is `user_profile` | The linked customer | Needed |
| `bill_to` is `self` | The developer | Needed |
| No `billing_policy` | The developer | Not needed |

The beta header follows the field: any request that carries `billing_policy` needs it, and requests without the field do not. Naming a user profile in the header does not move the charge on its own, since a body with no `billing_policy` leaves the developer paying.

One condition removes the last two rows as options. When Anthropic has limited the developer's organization to billing customers, the developer can't pay for requests itself.